**Our Claude API client re-serializes request bodies and sorts the keys alphabetically. I assumed that breaks thinking blocks, since the bytes differ. Does it?**

That assumption is mistaken. The prefix check, which models with preserved thinking such as Claude Sonnet 5.6 run on the thinking blocks you send back, confirms that `system`, `tools`, and earlier messages match what preceded each block when Claude produced it. The Claude API makes the comparison on parsed JSON, not on the text of the request body. Different JSON formatting or a different key order therefore isn't a change. The values still matter: a serializer that only reorders keys is harmless, while altering a single word of a tool description counts as a change.